**Do I need to be approved or invited before I can join the MCP authorization group? I work on an identity provider, not at Anthropic.**

No approval is needed. The Model Context Protocol (MCP) Authorization Interest Group, usually called the Auth IG, is open to anyone. You can join its Discord channel, attend its calls and contribute without applying for membership or going through any approval step.

Your background is one the group specifically looks for. It particularly wants three kinds of participants: identity-provider (IdP) vendors, MCP client and server implementers who ship authorization support, and operators who integrate MCP with enterprise IdPs. People outside those categories can still take part, because these describe who the group seeks most, and they are not entry requirements.